A solar panel monitoring company runs several AWS accounts in several regions. A developer describing one Amazon S3 bucket to Anthropic is unsure whether to enter the main account or the one holding the bucket, and whether the location matters.

Both matter when registering for customer-owned storage under Enterprise Frontier Safeguards (EFS, in beta) through the Admin API. The `provider_config` object identifies the bucket:

```json
{
  "type": "aws",
  "account_id": "111122223333",
  "bucket_name": "solar-claude-retention",
  "region": "us-east-1"
}
```

For Amazon S3, `type` holds `aws`. In `account_id` goes the 12-digit ID of whichever AWS account owns the bucket. The `region` value names the AWS region where the bucket sits, and it has to be among the regions Anthropic supports. A mismatch has a consequence: when the bucket is somewhere other than the stated `region`, activating it fails. He checks each field before sending the request.